A beekeeping supply store's webmaster already holds a Claude API key. He wants to poke at the API from his shell before writing the product-question widget he has planned, and he wonders whether Anthropic's command-line tool needs a config file or a sign-in first.

It needs neither. The `ant` CLI, which exposes every Claude API resource as a shell subcommand, accepts a static API key from the `ANTHROPIC_API_KEY` environment variable:

```sh
export ANTHROPIC_API_KEY="your-key-here"
ant models list
```

That variable sits first in the order `ant` uses to resolve credentials, and the first match wins. If he later signs in with a saved login profile, the exported key will override it (from `ant` 2.17.0, every profile except one passed with `--profile`). To use the profile then, he must unset the variable, because an empty `ANTHROPIC_API_KEY=""` still wins and authenticates with an empty key.